**Answering a purchasing team's five questions about Claude Fable 5.2**

An engineering lead wants budget approval for Claude Fable 5.2 and sends these answers to purchasing.

*What will the model be used for?* Anthropic built Claude Fable 5.2 for demanding reasoning and long-horizon agentic work. Typical jobs are agent sessions that last for hours, deep research across many steps, and analysis that ends in a finished document, spreadsheet, or deck.

*How long can we rely on it?* The model was released on November 9, 2026. Its status is Active (latest), and it will be retired no sooner than November 9, 2027.

*Where can we get it?* Six platforms carry it:

- Claude API
- Claude Platform on AWS
- Amazon Bedrock (bedrock-runtime)
- Microsoft Foundry
- Claude Models on Google Cloud (Google managed)
- Claude Models on Google Cloud (Anthropic managed)

*What are the rates, and are there discounts?* Prices are quoted per million tokens (MTok). Input is $8 and output is $40. Requests sent through the Batch API get 50% off both, which works out to $4 and $20. Prompt caching has separate rates. Writing to the cache costs more than ordinary input, at $10 / MTok for the 5-minute cache and $16 / MTok for the 1-hour cache, while reading from it costs $0.20 / MTok.

*Should we ask for Claude Mythos 5.2 instead?* Its capabilities, specifications, and pricing are the same as those of Claude Fable 5.2, so the budget figures would not change. The difference is eligibility. Only organizations verified through one of Anthropic's verification programs, such as the Cyber Verification Program, can use Claude Mythos 5.2. An organization that wants it applies to the program covering its use case or contacts its account team.